The `.devcontainer/` directory in the `anthropics/claude-code` repository holds Claude Code's reference dev container configuration, and it can be reused in another project. Copy the whole directory into your repository, then edit the Dockerfile so that it matches your toolchain. A project that has a dev container setup in place can skip the copy and add only the Claude Code Dev Container Feature, which installs Claude Code into any dev container. The reference is a working example and is not a maintained base image.